Amara passes an opened file to Claude in her grant-review tool. When a call fails and she tries again, the file arrives empty. She is working with a message thread, the beta helper in the Anthropic Ruby SDK that keeps a conversation on the server, and retries there have rules for files.

A file has to stay open and unchanged for a retry. Who rewinds it to the start depends on resumption, the beta capability for continuing a reply that stopped early. With resumption on, the thread rewinds files. With it off, as in Amara's tool, she must rewind them herself or they are sent empty.

```ruby
file.rewind        # before retrying with resumption off
data = pipe.read   # read a pipe into a string first
```

A pipe cannot be rewound, so its contents should be read into a string before they are passed to the thread.